**`allowed_domains` matching, host by host**

`allowed_domains` and `blocked_domains` on the Claude Managed Agents web tools, `web_search` and `web_fetch` (beta header `managed-agents-2026-04-01`), match an entry against its own host and every subdomain of it. Parent and sibling hosts fall outside.

| Entry | Host | Covered? |
| --- | --- | --- |
| `example.com` | `docs.example.com` | yes |
| `docs.example.com` | `docs.example.com` | yes |
| `docs.example.com` | `example.com` | no |
| `docs.example.com` | `api.example.com` | no |

Letter case plays no part in the comparison, so `Docs.Example.com` and `docs.example.com` match the same hosts.